Before a TypeScript worker can poll for sessions in a self-hosted Claude Managed Agents environment, the same credential goes in two places: `authToken` on the Anthropic client and `environmentKey` on `EnvironmentWorker`, the helper that polls, dispatches and executes tools. The Python equivalents are `auth_token=` and `environment_key=`. Its scope is the work queue of one environment, and it comes from the Console's "Generate environment key" action. That credential is `ANTHROPIC_ENVIRONMENT_KEY`. It isn't accepted on Claude Platform on AWS or on Claude Models on Google Cloud (Anthropic managed), where workers authenticate with cloud-provider credentials.